**Settling a dispute at the tournament table**

Referees at a fencing tournament use an app that answers questions from the federation's rulebook. A coach challenges a ruling, and "the app said so" is not an acceptable reply. The developer tried prompting Claude to add quotes and then string-matching them against the rulebook, which was brittle.

Citations is the Claude Platform feature for this. With it, Claude's answers about your documents cite the exact passages that support each claim.

The app supplies the rulebook as a document and uses Citations for its questions. An answer that makes two claims, one about right of way and one about the penalty, ties each claim to the passage behind it. The app can show those passages beside the answer so that the referee and the coach read the rule's own wording.